`s3:GetObject`, `s3:ListBucket` and `kms:Decrypt` are the permissions your own users need to read transcripts and review files in a Claude Enterprise Frontier Safeguards (EFS) bucket. Grant them in the users' own IAM policies. Scope `s3:GetObject` to `transcripts/`, `review-cases/`, `review-responses/`, `review-summaries/` and `review-notices/`, limit `s3:ListBucket` to those folders with an `s3:prefix` condition, and allow `kms:Decrypt` on the bucket's key. Earlier versions also take `s3:GetObjectVersion` and `s3:ListBucketVersions`, limited the same way. Grant nothing in S3 on other folders, since the key encrypts retained data too.